`kubectl get pods` with a JSONPath output prints the connect token Secret that each pod of a Helm-installed Claude Enterprise MCP tunnel reads. Use it after switching from a leaked token's Secret to a new one, on an install where you store the token yourself.

```bash
kubectl -n mcp-tunnel get pods -l app.kubernetes.io/instance=mcp-tunnel,app.kubernetes.io/component=gateway \
  -o jsonpath='{..env[?(@.name=="TUNNEL_TOKEN")].valueFrom.secretKeyRef.name}'
```

Delete the old Secret only when the output holds the new name and no other. Keep the `mcp-tunnel` Secret. For an install with another name, replace `mcp-tunnel` with that name.